**Suppose an RFQ leaves a field blank and the answer could rule us out. The skill would no-bid it right there to be safe, wouldn't it?**

No. In the Claude for Manufacturing `customer-inquiry-intake` skill, a hard disqualifier is a violation that halts the automated sequence with a no-bid recommendation, and only violations determinable from stated facts qualify. When the disqualifier hinges on a missing field, it becomes an input to the scored recommendation instead. The skill's reasoning is that "stopping on a blank is guessing", and that stopping would keep the plant from asking the customer the very question that settles the matter.

Softer concerns in a request for quote (RFQ) are handled the same way. A tight but achievable tolerance, an awkward material or a date that looks difficult carries forward as scoring input and stops nothing.